# Zoom RTMS in JavaScript and in Python: a comparison

The RTMS SDK quickstart in the partner-built Zoom plugin (`anthropics/knowledge-work-plugins`) shows how to receive Zoom RTMS media, such as live transcripts, in two languages. Both versions wait for a webhook announcing a started stream, create a client and call `client.join(payload)`. They differ in wiring.

| Aspect | JavaScript with Express | Python |
|---|---|---|
| Import | `import rtms from "@zoom/rtms"` | `import rtms` |
| Webhook handler | `rtms.createWebhookHandler(callback, '/webhook')` mounted with `app.post('/webhook', ...)` | function decorated with `@rtms.onWebhookEvent` |
| Reading the event | destructured `{ event, payload }` | `webhook.get('event')` and `webhook.get('payload', {})` |
| New client | `new rtms.Client()` | `rtms.Client()` |
| Start-up | `app.listen(3000, ...)` | `rtms.run()` |

The Express version first calls `app.use(express.json())`, and its callback skips every event except `meeting.rtms_started`, `webinar.rtms_started` and `session.rtms_started`. The Python version reads its environment variables through `load_dotenv()` from the `dotenv` module.

Callback registration is the larger difference. JavaScript passes a function to a method, while Python applies decorators such as `@client.onTranscriptData`, `@client.onJoinConfirm` and `@client.onLeave`. The transcript signatures also differ, because Python inserts a `size` argument after `data`:

```javascript
client.onTranscriptData((data, timestamp, metadata) => {
  console.log(`${metadata.userName}: ${data.toString('utf8')}`);
});
```

```python
@client.onTranscriptData
def on_transcript(data, size, timestamp, metadata):
    text = data.decode('utf-8')
    print(f'[{metadata.userName}]: {text}')
```

A handler ported from JavaScript to Python therefore goes from three parameters to four, and it turns the bytes into text with `data.decode('utf-8')` in place of `data.toString('utf8')`.